**`setPublisherModelConfig` in EFS setup**

`setPublisherModelConfig` is the Google Cloud call that turns off Google's data retention and data sharing settings for one Claude model, as Enterprise Frontier Safeguards (EFS, in beta) requires. A platform runs it for each project, model, and endpoint where either setting is on. `HOST` and `LOCATION` belong to the endpoint, such as `aiplatform.us.rep.googleapis.com` and `us`.

```bash
curl "https://HOST/v1beta1/projects/PROJECT_ID/locations/LOCATION/publishers/anthropic/models/MODEL:setPublisherModelConfig" \
  -H "Authorization: Bearer $(gcloud auth print-access-token)" \
  -H "content-type: application/json" \
  -d '{
    "publisherModelConfig": {
      "claudeFeatureConfig": {"advancedAiEnabled": false},
      "dataSharingEnabledProvider": "MODEL_PROVIDER_UNSPECIFIED"
    },
    "updateMask": "claudeFeatureConfig.advancedAiEnabled,dataSharingEnabledProvider"
  }'
```